**How to turn on Claude prompt caching with one argument (Python SDK)**

Prompt caching lets the Claude API reuse a prompt prefix that it has already seen, provided the bytes are identical. The shortest route to it is automatic placement.

**1. Serialize prompt data deterministically.** Any dictionary rendered into the prefix should go through `json.dumps` with `sort_keys=True`. Without it, the bytes can differ between requests. Looping over a `set` is similarly unsafe, so sort it first.

**2. Pass `cache_control` at the top level of `messages.create()`.** The breakpoint, which marks the end of the cached prefix, then lands on the last cacheable block without any block-level markers.

```python
import json

system = (INSTRUCTIONS
          + json.dumps(catalog, sort_keys=True)
          + ", ".join(sorted(tag_set)))

response = client.messages.create(
    model=MODEL,
    max_tokens=1024,
    cache_control={"type": "ephemeral"},
    system=[{"type": "text", "text": system}],
    messages=messages,
)
```

Here `client` is the SDK client and `MODEL` holds the model name. Use explicit markers on content blocks instead when the position of the breakpoint has to be controlled.

**3. Make sure the prompt is long enough.** A prefix needs at least 512 tokens on Claude Opus 5, Opus 5.5, Opus 5.6, Sonnet 5.5, Sonnet 5.6, Haiku 5.5, Fable 5, Fable 5.1, Fable 5.2, Mythos 5, Mythos 5.1 and Mythos 5.2. Check Anthropic's prompt caching docs before relying on those values. Older models such as Opus 4.8 require more. If the prefix is too short, the call returns normally with `cache_creation_input_tokens: 0`.

**4. Account for the write.** The code uses the default 5-minute lifetime, whose write is billed at 1.25× the base input price. The 1-hour lifetime is billed at 2×. It carries an entry through quiet spells in bursty traffic, and it takes more reads to earn back its price.